`claude-opus-5-5-fast` is the separate Microsoft Foundry deployment that provides fast mode for Claude Opus 5.5, and it is available hosted on Azure only. Fast mode on Claude Opus 5.5 is priced at $8 / $40 and works without a beta flag. The model has no fast mode on Amazon Bedrock, Claude Platform on AWS or Vertex AI.